An on-call alerting tool written in Go has Claude condense noisy incident threads. Its maintainer wants the newer API revision and assumes that raising a version number will be enough.

The source files need edits too. Version 2.0.0 of the Anthropic Go SDK is the first to use Claude API version `2026-10-21`, and a new major version of a Go module has a new import path. The module path is now `github.com/anthropics/anthropic-sdk-go/v2`.

First, the maintainer changes each import of `github.com/anthropics/anthropic-sdk-go`, and of its packages such as `option`, to start with the new path:

```go
// Before
import "github.com/anthropics/anthropic-sdk-go/option"

// After
import "github.com/anthropics/anthropic-sdk-go/v2/option"
```

Once the imports are updated, this command fetches the module:

```bash
go get github.com/anthropics/anthropic-sdk-go/v2
```

The alerting tool then needs its fixes for the breaking changes and for the new SDK version, followed by testing against `2026-10-21` before release.